A data retention exemption that covers the program comes before everything else for security teams who want verified cyber access to Claude on Amazon Bedrock. A team that holds one and has been approved has two steps left. It links its account, and then it turns on its tier under "Access on linked accounts," found in Anthropic's Verification Portal on the page for the Cyber Verification Program (CVP).